Uploading, listing, deleting, downloading and reading metadata are the five file operations that a Java application performs against the Claude Files API, and all five start from the same place in the Claude Java SDK. That place is `client.files()`. The upload method takes a `FileUploadParams` object, `.list()` takes nothing, and the other three each take a `String fileId`. A project needs SDK 2.56.0 or later to make these calls with no beta header.

```java
client.files().list();
client.files().retrieveMetadata(fileId);
client.files().download(fileId);
client.files().delete(fileId);
```